**Why Anthropic built a buying agent for inbound sales**

Inbound sales is the handling of prospects who approach a company on their own. In an article dated September 30, 2026, Carl Johnson, a sales development leader at Anthropic, described how his team rebuilt that process around a Claude-powered buying agent. The agent runs on Claude Managed Agents (beta) and takes a prospect from "I want Claude for my company" to a completed purchase.

The earlier process had three steps. A buyer filled out the Contact Sales form, a business development rep (BDR) qualified the lead, and the BDR passed it to an account executive. Johnson wrote that this still works well when a team can talk to everyone who is interested, but Anthropic was receiving tens of thousands of inbound requests every month and the BDR team couldn't keep up. Prospects sometimes waited multiple days to learn what a plan costs, whether there is a seat minimum, or whether Anthropic can meet HIPAA's contract requirements, although the documentation and support articles already held the answers.

The team set goals for both sides of the conversation. Every customer was to get a knowledgeable answer at any hour and in any language, and to buy however they preferred, which often means without talking to a sales rep. Reps were to spend their time on conversations where they can change the outcome.

By the date of the article, Johnson reported, the agent held thousands of conversations a day, around the clock. Customers it escalated to the sales team turned into opportunities more than twice as often as leads from the old form, and they closed about five days faster. Anthropic intentionally left the experience opt-in, so customers choose at the start whether to talk to the agent or to a sales rep.